**Q: A colleague told me the openshell-policy quickstart filed a bug because OpenShell's binary rules also cover child processes. Did it?**

No. The ISSUES.md of the openshell-policy reference in anthropics/claude-quickstarts does mention that binary rules extend to child processes, but it labels that item "Not an issue" and keeps it outside the eight numbered NVIDIA OpenShell issues.

One other item sits outside the numbered list, with a different status. Sandbox JWT expiry is marked as not yet re-checked on OpenShell 0.1.2, the version on which the project saw its issues unless an entry says otherwise. Neither of the two items has a number or an impact listed in the file's summary table.